**I figured copyright reports to Anthropic were anonymous. Will the Claude user I report find out who complained?**

Don't count on anonymity. If Anthropic acts on your copyright report, it may tell the affected Claude user the name of the rightsholder and the work you identified in the report. Anthropic also notifies that user of its action, where it can identify them, and gives them the reasons for it. Notification and reasons follow when Anthropic acts and can identify the user, while sharing the rightsholder's name and the work is something Anthropic may do.